A procurement manager is under pressure to sign one long contract with a single AI supplier, but different departments keep asking for different tools. Canva, the design and collaboration platform, chose not to lock in a single AI vendor. According to Anthropic's customer story about Canva, the company deliberately created an ecosystem of AI tools and offered them to its employees. Samantha Garrett, head of Canva's internal AI Solutions team, gave the reason: "We knew there would be rapid developments in different tools that would benefit different groups. We wanted to provide room for experimentation." Canva expected the tools to change quickly and to suit different groups, so it kept several available. Claude was one of the tools in that multi-vendor setup.